**Renamed or only retyped: sorting Java getters for the v3 upgrade**

Some getters need a new name and a new return type when moving from v2 to v3 of the Anthropic Java SDK, and others need only the type. An absent value is now an empty `Optional` instead of `null`. Only the type changes for `McpResourceFile.filename()` and `mimeType()`, `CredentialSource.detail()`, and `HttpRequest.body()`. Calls to `getTimeout()`, `getResponseValidation()`, `getFollowRedirects()`, `getFallbackState()`, and `getOpenTelemetry()` lose `get` (`timeout()`, for example) on `RequestOptions`.

```java
// Before
String filename = file.filename();
if (filename != null) {}

// After
Optional<String> filename = file.filename();
if (filename.isPresent()) {}
```